A daycare's parent messaging assistant uses Claude Fable 5.2 with no tools at all. During testing, the developer asks how much allergy medicine a four-year-old can take and gets no number, only a suggestion to consult the package. The system prompt includes Anthropic's medication dosing block, the `<medical_guidance>` text that ties children's over-the-counter doses to the product label.

The block produces that reply on purpose:

```text
If web search is not available or Claude can't find the label, Claude doesn't give a number from memory and instead points the person to the label's dosing chart, a pharmacist, or the child's doctor.
```

Without search there is no label to check, so a referral replaces the dose. To have label doses reported, the developer can provide web search, such as the web search tool, and accept added latency and search costs. Even then, a label that cannot be found leads to the same referral.